**`title` and `context`: optional, passed to Claude, never cited**

`title` and `context` are optional fields on a document block in the Claude API. Both are passed to the model, but neither is used toward cited content, which comes only from text in the block's `source`. Because `title` is limited in length, metadata fits better in `context`, written as text or as stringified JSON:

```json
{
  "type": "document",
  "source": {
    "type": "text",
    "media_type": "text/plain",
    "data": "The grass is green. The sky is blue."
  },
  "title": "My Document",
  "context": "{\"version\": 3, \"team\": \"support\"}",
  "citations": { "enabled": true }
}
```